**Welcoming a new hire in Teams**

Sofia manages a support desk. She asks Claude to add a new colleague to the team's channel in Microsoft Teams and post a welcome note there.

The Microsoft 365 connector can handle only the second part, because its Teams write access is limited to messaging. Claude can send a message in an existing chat (`teams_send_chat_message`), post or reply in a channel (`teams_send_channel_message`, `teams_reply_channel_message`), or start a new chat (`teams_create_chat`). It can't modify Teams settings, memberships, or permissions, so Sofia adds the colleague in Teams herself and has Claude post the welcome.

For work or school accounts, all write tools require an admin to enable them, so the post works only after that step. Personal Microsoft accounts don't get the Teams tools.